**Q: Our engineers keep API keys in environment variables. Can a Claude Code mod see those, and would I know which ones?**

It can. A mod is a plugin running code inside Claude Code, and one that calls `$.env.get` or `$.settings.read` reads environment variables and settings, which can hold API keys. Run `claude plugin validate` on the plugin's directory: those methods show up on the `calls:` lines, and an `env reads:` line names each variable.

Check for writes too. `$.env.set` sets an environment variable for Claude Code and for the commands and MCP servers it starts afterward, which can change what those programs run. Each such variable is named on an `env writes:` line.